Some Claude API requests include a system prompt that the developer never wrote. The API inserts one to support Claude's reasoning, and the condition for it is that the thinking feature is active on the request. A developer reviewing token usage on such a request is therefore looking at a call that contained this supporting system prompt as well as the content the application sent.